**Q: Zoom Meeting SDK, Windows, screen share capture: which controllers do I need, and where do they come from?**

You need two, and `IMeetingService` supplies both. In the screen share capture example of the partner-built Zoom plugin (Anthropic's knowledge-work-plugins repository), `GetMeetingShareController()` returns an `IMeetingShareController`, which offers `GetViewableSharingUserList()` for listing the users who are currently sharing. `GetMeetingRecordingController()` returns an `IMeetingRecordingController`, which offers `StartRawRecording()`. The example starts raw recording first and notes that it is required for raw data access. It fetches both controllers from an `IMeetingService*` named `meetingService`:

```cpp
IMeetingShareController* g_shareController = nullptr;
IMeetingRecordingController* g_recordController = nullptr;

g_shareController = meetingService->GetMeetingShareController();
g_recordController = meetingService->GetMeetingRecordingController();
```